A user who starts a protocol when intervention metadata is already on file gets to decide what happens next. After seeing the information currently saved about the device or drug, the user is offered three choices: (a) continue with the existing intervention, (b) create a new intervention, or (c) update the existing metadata. This behavior is triggered by the presence of `waypoints/intervention_metadata.json` and is prescribed for Claude in the initialization step of the clinical-trial-protocol skill from Anthropic's anthropics/healthcare repository on GitHub.